**Bulk jobs are fine, but context pruning needs care**

Running many advisor-assisted Claude API requests as a batch works, and every item reports its own token breakdown in `usage.iterations`. Pruning a conversation is less straightforward. Removing earlier thinking makes the advisor model miss its prompt cache, so cost rises although the advice is just as good; this happens with `clear_thinking` unless `keep` is `"all"`. Removing tool activity with `clear_tool_uses` lacks full compatibility with the advisor's blocks. Both are context editing options, and the caveats concern the beta advisor tool, `advisor_20260301`.